Four tools, all sharing the prefix `ZohoMCP_`, appear under the Tools heading of one Claude marketplace listing for a website analysis and optimization connector:

```
ZohoMCP_executeTool
ZohoMCP_getFeatures
ZohoMCP_getSchema
ZohoMCP_listTools
```

They belong to the Zoho PageSense MCP connector, also called the Zoho PageSense MCP Server, which is described on the marketplace as enabling AI assistants to analyze and optimize website visitor behavior in natural language.